# How to list identity and sign-in events with the Compliance API

`GET /v1/compliance/activities` returns an organization's activities, and `activity_types[]` selects them by type. Build an identity view in four steps.

1. **Start with provisioning.** SCIM provisioning of users is logged as `scim_user_created`, `scim_user_updated` and `scim_user_deleted`.

2. **Add sign-in and sign-out.** An SSO flow begins with `sso_login_initiated`, and attempts are recorded as `sso_login_succeeded` or `sso_login_failed`. Use of the second factor magic link is `sso_second_factor_magic_link`. A sign-in through Google, Apple or Microsoft is `social_login_succeeded`. `user_logged_out` covers signing out of one session or all of them, and `session_revoked` covers a user revoking a specific session.

3. **Add step-up checks.** Step-up authentication is an additional identity check that confirms a sensitive action. Its outcome is `step_up_authentication_succeeded` or `step_up_authentication_failed`. The passkey for such confirmations is tracked by `step_up_credential_enrolled` and `step_up_credential_revoked`.

4. **Add devices and second steps.** A trusted device can confirm the user's identity for sensitive actions. Include `trusted_device_enrolled`, `trusted_device_revoked` and `trusted_device_credential_rotated`, the last meaning that the device's identity-verification credential moved to a new key. Finish with `two_step_verification_method_added` and `two_step_verification_method_removed`.

A narrower request for failures only:

```http
GET /v1/compliance/activities?activity_types[]=sso_login_failed&activity_types[]=step_up_authentication_failed
```

Some sign-in, failed sign-in and sign-out activities apply to several organizations, and the feed records a copy for each. A key restricted to one organization returns that organization's copies, each with its own `id`. A key for the parent organization never returns copies.